**Briefing: Validation in the instrument-data-to-allotrope Skill**

**Subject.** The instrument-data-to-allotrope skill in Anthropic's bio-research plugin (anthropics/knowledge-work-plugins on GitHub) produces Allotrope Simple Model (ASM) JSON from instrument files. It directs Claude to validate that output every time, before the user receives it.

**Commands.**

```bash
python scripts/validate_asm.py output.json
python scripts/validate_asm.py output.json --reference known_good.json  # Compare to reference
python scripts/validate_asm.py output.json --strict  # Treat warnings as errors
```

**Basis of the rules.** The rules follow the December 2024 Allotrope ASM specification, published at https://gitlab.com/allotrope-public/asm, and were last updated on 2026-01-07.

**Warnings versus errors.** By default the validator is soft. An unrecognized technique, unit or sample role raises a warning rather than an error. The purpose is forward compatibility: if Allotrope adds a value after December 2024, the validator flags it for manual verification and does not block it. Running with `--strict` turns those warnings into errors.

**Checks performed.**
- The technique is chosen correctly, for instance multi-analyte profiling versus plate reader.
- Field names follow the convention of being space-separated, not hyphenated.
- Measurements and calculated values have unique identifiers.
- Required metadata is present.
- Units and sample roles are valid, with soft handling of unknown values.
- Calculated data is traceable through `data-source-aggregate-document`.

**The traceability check in detail.** The skill makes this link compulsory for calculated values. Each `data-source-document` entry supplies a `data-source-identifier` and a `data-source-feature`. In the skill's example, a `calculated-data-document` entry with the `calculated-data-identifier` `SAMPLE_B1_DIN_001`, the `calculated-data-name` "DNA integrity number" and a `calculated-result` of 9.5 "(unitless)" cites `SAMPLE_B1_MEASUREMENT` and the feature "electrophoresis trace".